An empty `text` block can appear in the transcript of a remote session (a Cowork session in an Anthropic-managed cloud environment) retrieved through the Claude Compliance API. This happens with some notes for the assistant that Claude's apps attach to a user's message and never display to the user: the "Retrieve remote session messages" endpoint withholds their content. The withholding does not apply to all added text, since other added text comes back complete. A withheld block carries this marker:

```
added_as_context: true
```